**Keeping the prompt cache while changing effort in Claude Code**

For Claude Code users on the Claude apps gateway, Google Cloud or Bedrock, adjusting effort mid-session left the prompt cache intact after the December 14, 2026 release, version 2.1.347, provided a newer model was in use. That release also let a single turn run at xhigh effort under the same conditions. The features concerned are `/effort`, which changes the level, and `ultrathink`, which runs its turn at xhigh.